The context window is Claude's working memory in Claude Code, Anthropic's agentic coding tool. It can hold a lot, but it cannot hold everything at once. This limit is where the agentic side of Claude Code comes in: Claude finds strategic ways to locate answers within a codebase without loading the entire codebase into context.